**Q: If we keep our Claude for Manufacturing rates in environment variables, onboarding won't print the numbers back to us, right?**

Correct. Environment variables are the stricter of the plugin's two routes for commercial rates. You set them, for example `MFG_BURDEN_RATE`, in the environment your Claude session runs in. The `onboarding` skill then confirms that the value is readable by name only, with a message such as `"burden rate is set"`, and never by value. The plant profile records the rate's state as *set in environment*. For the labor rate, that line looks like this:

```markdown
- **Labor rate:** set in environment (MFG_LABOR_RATE)
```

The line carries the variable name and never the number.